Claude Managed Agents keeps thinking, Claude's reasoning before an answer, on at all times. The product sets the thinking configuration itself, so an agent definition has no `thinking` field. To tune thinking, set effort on the agent's model; effort changes how readily and how deeply Claude thinks. A session signals thinking with a session event named `agent.thinking`, and that event carries no text.